Code that reads `processed_at` from everything arriving on a Claude Managed Agents event stream makes an assumption that holds only for persisted events. Those always come with `id`, `type` and `processed_at`. The stream also delivers previews of events, which exist nowhere but the stream, and the `id` in a preview identifies the event being previewed. The two preview events are called `event_start` and `event_delta`.